# Worked Example: A CMake Build for a Zoom Video SDK Bot on Linux

The Zoom plugin's `video-sdk/linux` skill, in Anthropic's knowledge-work-plugins repository, supplies this `CMakeLists.txt` template:

```cmake
cmake_minimum_required(VERSION 3.14)
project(ZoomVideoSDKBot VERSION 1.0.0 LANGUAGES CXX)

set(CMAKE_CXX_STANDARD 17)
set(CMAKE_CXX_STANDARD_REQUIRED ON)

find_package(PkgConfig REQUIRED)
pkg_check_modules(GLIB REQUIRED glib-2.0)

# CRITICAL: Include both paths for nested SDK headers
include_directories(
    ${CMAKE_SOURCE_DIR}/include
    ${CMAKE_SOURCE_DIR}/include/zoom_video_sdk  # For helpers/ relative includes
    ${GLIB_INCLUDE_DIRS}
)

link_directories(${CMAKE_SOURCE_DIR}/lib/zoom_video_sdk)

set(SOURCES src/main.cpp src/ZoomDelegate.cpp)

add_executable(${PROJECT_NAME} ${SOURCES})

target_link_libraries(${PROJECT_NAME}
    videosdk
    ${GLIB_LIBRARIES}
    pthread
    Qt5Core Qt5Gui Qt5Network Qt5Qml Qt5Quick
)

set_target_properties(${PROJECT_NAME} PROPERTIES
    BUILD_RPATH "${CMAKE_SOURCE_DIR}/lib/zoom_video_sdk"
    INSTALL_RPATH "${CMAKE_SOURCE_DIR}/lib/zoom_video_sdk"
    RUNTIME_OUTPUT_DIRECTORY ${CMAKE_SOURCE_DIR}/bin
)
```

The opening lines require CMake 3.14 and C++17, and PkgConfig locates `glib-2.0`.

Two include paths are listed, and the skill calls this critical. The SDK headers live in `include/zoom_video_sdk/`: `zoom_video_sdk_api.h`, `zoom_video_sdk_interface.h`, `zoom_video_sdk_delegate_interface.h` and `zoom_video_sdk_def.h`. Below them is a `helpers/` folder of feature-specific interfaces, among them `zoom_video_sdk_audio_send_rawdata_interface.h` for virtual audio and `zoom_video_sdk_video_source_helper_interface.h` for video injection. Both `include` and `include/zoom_video_sdk` are needed because these nested headers use relative includes for `helpers/`.

The link step names `videosdk`, the GLib libraries, `pthread` and five Qt5 libraries. Those Qt5 libraries are the ones bundled with the SDK, not a system installation, which the skill says not to install. They are copied from the SDK samples' `qt_libs/Qt/lib/` into `lib/zoom_video_sdk`, and each gets a symlink such as `ln -sf libQt5Core.so.5 libQt5Core.so`.

Finally, `BUILD_RPATH` and `INSTALL_RPATH` both point to `lib/zoom_video_sdk`, and the executable is written to `bin`.